**The error `a drop after its next() was answered` in Claude Code**

If a prompt reaches Claude even though your Claude Code mod tried to block it, and the failure message contains `a drop after its next() was answered`, the order of operations in your hook is wrong. The JavaScript handler called `next(e)`, which released the prompt, and only then returned `drop`. This is a late drop from a `prompt.submit` hook. Run the check first, and reach `next` only on the path where the prompt should be sent.

```javascript
on('prompt.submit', async ($, e, next) => {
  if (e.text.includes('TODO')) return { drop: 'Finish the prompt first' }
  return next(e)
})
```